**Q: A user clicked Check for Updates… in Claude Desktop and got "Your organization’s settings haven’t loaded yet". They can't sign in on this version either. What now?**

That message appears on macOS and Windows when machine-wide device management sets `bootstrapUrl` to your organization's own bootstrap server (the endpoint that returns each user's configuration) and the app hasn't yet applied a response from it in that OS user account. Until it does, Claude Desktop gets no update, and **Check for Updates…** shows a message that begins with those words.

Applying a response takes a sign-in where your server asks for one. If users can't sign in with the version that they have, the app won't update itself, so distribute a newer version of Claude Desktop through your MDM.